`previous_message_not_found` appears on the second turn of every conversation in a homework-help app. The developer checks the ID being passed, and it matches the first reply exactly. The opening request is built by a separate function that sets only the `cache-diagnosis-2026-04-07` header.

That function is the cause. On September 9, 2026, cache diagnostics on the Claude API began storing a request's fingerprint, the record that a later turn refers back to, only when the request includes the `diagnostics` object. A header-only request was still accepted, so the first turn raised no error, but no fingerprint was stored for it. When turn two points `previous_message_id` at that turn, there is nothing to find.

Include `diagnostics` on every turn. The first request has no earlier message to name, so it sends:

```json
"diagnostics": {"previous_message_id": null}
```